**Doesn't redacting a memory version wipe the record that the change ever happened? That seems to defeat the point of an audit log.**

It doesn't. In a Claude Managed Agents memory store (beta), redact removes only the content of a historical version, one of the immutable snapshots created each time a memory changes. The record of who did what, and when, survives. The operation exists for compliance workflows such as removing leaked secrets or PII, or fulfilling user deletion requests. In the Python SDK you pass the version's ID and the store's ID:

```python
client.beta.memory_stores.memory_versions.redact(
    version_id,
    memory_store_id=store.id,
)
```

One exception applies: the version that is the current head of a live memory can't be redacted, only older ones.